Each morning Ingrid, a data engineer, starts Claude Code in her pipeline repository and types the same extra folder paths so Claude can also reach a shared schemas directory. On days she forgets, Claude can't work with those files until she adds them again.

She has been using the `--add-dir` flag, which adds working directories for Claude to read and edit:

```bash
claude --add-dir ../schemas
```

For folders she needs every time, Claude Code has a setting that persists them. Putting the directories in `permissions.additionalDirectories` in her settings keeps them available across sessions, with no flag to remember at launch. The flag still suits a one-off case, such as looking into a neighboring project for an afternoon, while the setting suits the directories that are part of her daily work.